The Claude Platform error reference holds the raw HTTP status code definitions for the Claude API. It matters to Claude Code users because Claude Code gets its model responses by calling the Claude API, which means most of its runtime errors, though not all, map to an underlying API error code. What an error means inside Claude Code, and how to recover from it, is covered by the Claude Code error reference.